**Auditing context edits before moving an agent to threads**

Before adding `thread` to an agent's Claude Messages API requests, check its context editing setup, because message threads (beta) reject nearly all of it with a 400 error. Any use of `clear_tool_uses_20250919` has to go. `clear_thinking_20251015` can stay only if `keep` is present and equals `"all"`; leaving `keep` out fails just as a different value does. When the error includes `error.details.unsupported`, unsupported context management or compaction shows up as `context_management`.